The `Authorization` and `anthropic-version` headers are the two headers in the example request for `/v1/organizations/analytics/skills`, the Claude API's Get Skill Usage endpoint. `Authorization` carries the API key as a bearer token, and `anthropic-version` is set to `2026-10-21`. In curl they look like this:

```bash
-H 'anthropic-version: 2026-10-21' \
-H "Authorization: Bearer $ANTHROPIC_API_KEY"
```

The endpoint serves organizations on a Claude Enterprise plan, and the bearer token has to be an API key with the `read:analytics` scope.